To let its content agents adapt instead of stepping through a fixed order, AirOps gives them execution instructions that Claude reads and interprets. The choice of which AirOps tools to call is left to Claude, which works across sections without a rigid sequence. AirOps, whose agent runtime for marketing teams is built on Claude and the Claude Agent SDK, calls these instructions "playbooks."